`anthropic.ThinkingConfigParamOfEnabled(N)` enables thinking in the Anthropic Go SDK for older Claude models, those that precede Opus 4.6 and Sonnet 4.6, from which adaptive thinking is recommended. N is the token budget for Claude's reasoning, and the Claude API puts two limits on it: the minimum is 1024, and it must be less than the request's `MaxTokens`.

```go
// fields of anthropic.MessageNewParams, for an older model
MaxTokens: 16000,
Thinking:  anthropic.ThinkingConfigParamOfEnabled(1024),
```